A custom tool, in Claude Managed Agents (beta), is a user-defined tool that sits beside the built-in ones. The developer's application runs it separately and hands the result back, and Claude uses that result to carry on with the task. Custom tools are not the route for tools hosted on an MCP server, which reach an agent through the MCP connector instead. An entry in the agent's `tools` declares a custom tool:

```json
{
  "type": "custom",
  "name": "get_weather",
  "description": "Get current weather for a location",
  "input_schema": {
    "type": "object",
    "properties": { "location": { "type": "string", "description": "City name" } },
    "required": ["location"]
  }
}
```